**What does the board-minutes skill actually hand me at the end?**

The board-minutes skill, part of Anthropic's corporate-legal plugin in the GitHub repository anthropics/claude-for-legal, handles output in Step 5, titled "Output and review prompts." That step tells Claude to produce the full draft of the minutes. After the draft, Claude adds a review checklist headed "REVIEW CHECKLIST — please verify before circulating:". You get two things in order: a complete draft of the board or committee minutes, then a list of items for a person to check before the minutes go out to anyone.